**Q: Upload says "Could not find SKILL.md in uploaded folder" but my skill.md is right there. What gives?**

The lowercase name is the problem. According to Anthropic's "The Complete Guide to Building Skills for Claude," the error "Could not find SKILL.md in uploaded folder" means the file is not named exactly SKILL.md. The name is case-sensitive, so `skill.md` does not match.

The guide's fix has two parts. Rename the file to `SKILL.md`, then verify the change by listing the folder's contents:

```bash
ls -la
```

The output should show `SKILL.md` with that exact capitalization.